Speed matters for the first reply in a live trivia-host app, so its `claude-opus-5-6` requests use fast mode. The rare backup answer after a refusal is another matter: the developer would accept standard speed there to pay standard prices.

Server-side fallback allows that choice per attempt. It is the Claude API beta feature, enabled with the header `server-side-fallback-2026-07-01`, that retries a refused request on another model. Any attempt that runs in fast mode, including a fallback attempt, follows fast mode pricing. To opt one backup model out, set `speed` to `null` on its entry in the `fallbacks` field:

```json
"speed": null
```

That entry's attempt then runs at standard speed and is billed at standard prices.